The Kubernetes Secret named `mcp-tunnel` must survive a failed Helm install of a Claude Enterprise MCP tunnel. It can hold a certificate authority (CA) that is already on the tunnel, so don't delete it. The same warning covers the namespace that contains it. On an install that uses another install name, read that name in place of `mcp-tunnel`. Recovery consists of correcting the setup error and running setup again.